A marketing lead at a home-budgeting startup drafts nine customer profiles, sorted as young city renters, suburban parents in their forties, and so on. She asks the product team whether these will help decide what to build.

Anthropic's product-management plugin lists two common persona mistakes in its synthesize-research skill that apply to her draft. The first is demographic personas, defined by age, gender or location instead of behavior. The skill's reason is that "Behavior predicts product needs better than demographics." The second is having too many: it calls 3-5 personas the sweet spot, because more than that are not actionable.

To follow the skill, she would regroup participants by similar behaviors, goals and contexts, then keep three to five of those clusters as her personas.